Sharing a Claude Cowork live artifact, meaning an artifact made in Cowork before August 19, 2026, stays within the organization. There are no external or public links, and the sharer can't select individual recipients. Anyone in the organization who has the link can open the artifact.